A second-grade teacher types a broad code from her pacing guide and is surprised to get a whole list of standards back, while her colleague's more specific code produced just one.

This follows from how code search works in `find_standard_statement`, the Learning Commons Knowledge Graph tool that Anthropic's `k12-lesson-differentiation` skill uses to look up standards. A code search is a prefix match: it returns the code itself and everything beneath it.

```
find_standard_statement(code="3.NF.A.1", academicSubject="Mathematics")
find_standard_statement(code="2.OA", academicSubject="Mathematics")
```

The first call names a leaf, `3.NF.A.1`, so only that standard comes back. The second names a parent, `2.OA`, so the result is `2.OA` plus all `2.OA.*` standards. The skill searches by code whenever the source lesson or the teacher provides one.